**Q: We saved a Security posture attestation with no end date, so it stays until a human touches it. Correct?**

That holds for manual controls, where a person decides the result. The other two kinds of control on the claude.ai Security posture page can lose an attestation without anyone editing it.

On an automatic control (rated by a check, like `sso_enabled`) or an information-only control (reported but not rated, like `allowed_invite_domains`), the attestation ends when the control's current value (`current_value`) changes. An accepted risk (`accepted_risk`), meaning that the control isn't in place and the organization accepts that, also ends on some automatic controls once the check passes. This second rule covers only some automatic controls.

The Compliance API Activity Feed records automatic endings only sometimes.